A litigation paralegal is gathering files for two patent charts, one against a competitor's product and one against older publications, and he asks what to collect and how each reference will be cited. In patent mode, the `/claim-chart` skill of Anthropic's litigation-legal plugin draws accused-product evidence from documentation, manuals, data sheets, source code, teardowns, deposition testimony and expert reports. For prior art, the pin cite (a citation to an exact location) depends on the type of reference. US patents are cited by column and line, published applications by paragraph, and non-patent literature (NPL) by page and figure. The skill requires every cell of the chart to be pin-cited, so he should pull copies in which those columns, paragraphs, pages and figures can be found.